**Three outcomes of the code execution tool**

A result from the code execution tool takes a plain, an encrypted or an error form in requests to Claude's beta Messages API. The plain form is `code_execution_result` and the encrypted form is `encrypted_code_execution_result`. The error form, `code_execution_tool_result_error`, carries one of four codes: `execution_time_exceeded`, `too_many_requests`, `unavailable` or `invalid_tool_input`. One block type wraps all three in its required `content`, needs a `tool_use_id`, and optionally takes `cache_control`: the `code_execution_tool_result` block.